**How a `schema_enforcement_failed` result is normally delivered**

`schema_enforcement_failed`, returned by Claude models later than Claude 5.5 when structured output misses its schema, usually isn't an error. The Claude API answers with HTTP status 200 and bills the response. Its `content` can be empty, and any JSON can be cut short or missing altogether. Four settings change what you receive: Amazon Bedrock, message threads, batch results and OpenAI SDK compatibility.